**Q: My understanding is that if the day's report flagged output as provisional, the claude-for-manufacturing trend chart keeps that flag. Is that so?**

That's right. The plugin's pulse day record, which `morning-plant-pulse` writes for each site and production day, has a required boolean called `output_provisional`. It is true when any match behind the output totals rests on a normalization nobody has approved. When the field is true, the contract says the output point in the trend carries the provisional mark, as the day's report did. The flag is separate from completeness. The contract's sample record for 30 August has both of these values:

```yaml
data_complete: true
output_provisional: true
```

That day's exports were complete, and its output point is still marked provisional.